**CompleteResult in MCP**

CompleteResult is the result that a Model Context Protocol (MCP) server returns for a `completion/complete` request. It contains a `completion` object with three fields. `values` is the array of suggestions, `total` is an optional count of all matches, and `hasMore` is an optional boolean indicating whether additional results exist. A response for the typed text `py` looks like this:

```json
{
  "jsonrpc": "2.0",
  "id": 1,
  "result": {
    "resultType": "complete",
    "completion": {
      "values": ["python", "pytorch", "pyside"],
      "total": 10,
      "hasMore": true
    }
  }
}
```